**Q: I submitted 500 prompts as a Claude batch and my Java program printed 493 answers. No exception. Where did the other seven go?**

If your code only looks at `succeeded()`, it passes over the other outcomes silently. A Message Batches API request that did not succeed shows up as errored, canceled or expired, and the Java SDK exposes each one for an `ifPresent` check:

```java
String id = response.customId();
response.result().errored().ifPresent(failed ->
    System.out.println(id + ": " + failed.error().error()));
response.result().canceled().ifPresent(canceled -> System.out.println(id + ": canceled"));
response.result().expired().ifPresent(expired -> System.out.println(id + ": expired - resubmit"));
```

For an errored request, `failed.error().error()` has the details. Any request reported as expired should be resubmitted.